**Our integration reschedules Zoom meetings a lot. I assumed the daily cap only counts new meetings, so edits are unlimited. Have I got that right?**

Updates fall under the limit too. According to the meeting lifecycle example in the Zoom plugin's rest-api skill (`partner-built/zoom-plugin` in Anthropic's knowledge-work-plugins GitHub repository), meeting and webinar create/update operations are limited to 100 per day per user. The limit therefore covers webinars as well as meetings, and updates as well as creation. It is stated per user, and it resets at 00:00 UTC. In its retry code, the example treats an error message containing `Too many requests` as the sign that the per-user limit has been hit.